A birdwatching app's identification agent should consult three ornithology sites and nothing else. The developer first wrote "only use these sites" in the system prompt, then moved to a proper setting, and now one of the three sites cannot be reached at all.

In Claude Managed Agents (beta), the reach of the `web_search` and `web_fetch` tools is restricted on the toolset `configs` entry: `allowed_domains` names the sites that may be reached, and `blocked_domains` names the ones that may not. For a short approved list, `allowed_domains` is the fit.

The unreachable site points to a second layer. If the session's environment uses `limited` networking, that environment's `allowed_hosts` applies to both web tools too. The developer should check that the third site appears in `allowed_hosts` as well as in `allowed_domains`.